A junior banker has been handed a research spreadsheet full of finished numbers, including projections, multiples and market shares, and must move them into a client presentation template by morning. She wonders whether to rebuild every figure from scratch or simply trust them.

The pitch-deck skill of the Pitch Agent plugin, in Anthropic's GitHub repository anthropics/financial-services, takes a middle path. Its reference file `calculation-standards.md`, titled "Calculation Verification Reference", supplies formulas and guidelines for verifying pre-calculated values in source data before templates are populated. The file assumes that the incoming data already contains calculated figures, so its formulas serve to check accuracy. It covers key verification formulas, consensus methodology, rounding guidelines, a verification checklist and red flags to investigate. The repository's README adds that its agents draft work product for review by a qualified professional.